**`items.capabilities.thinking.types.between_tools`**

In the Anthropic Terraform provider's `anthropic_models` data source, `items.capabilities.thinking.types.between_tools` reports whether a model accepts thinking with type 'between_tools'. With that type, thinking is turned off, and any short progress updates the model writes between tool calls come back as thinking blocks. The value is false exactly when a request that sends 'between_tools' gets a 400 from that model. A true value does not guarantee acceptance: the request can still be rejected for another reason, such as an effort level the model does not allow with thinking off.

```text
items.capabilities.thinking.types.between_tools.supported   (Boolean)
```